To find the default settings that cover every tool from one MCP server, a user of Anthropic's public-beta Terraform provider, `anthropics/anthropic`, can read the agents returned by the `anthropic_beta_agents` data source. The resolved defaults come as a pair of values: a Boolean named `enabled` and an object named `permission_policy`, which gives the permission policy for tool execution. Both are read-only. The attribute that groups them under an agent's MCP toolset is `items.tools.mcp_toolset.default_config`, so their full schema paths are:

```
items.tools.mcp_toolset.default_config.enabled
items.tools.mcp_toolset.default_config.permission_policy
```